A climbing gym's route-setting assistant records which holds were used on each wall. Its developer reboots the box twice in one week, once by canceling the process and once by killing it outright. Only the second reboot cost the setters their afternoon's notes.

The assistant runs on Claude Managed Agents (beta) in a self-hosted sandbox, where a worker on the gym's own machine claims sessions and runs their tool calls. The two endings differ. A worker that is canceled while a session runs shuts that session down before it exits, just as it does when someone stops the session. A killed process runs no teardown at all, so edits to an attached memory store that had not yet synced are lost.

For future reboots, the developer makes sure SIGTERM cancels the worker, sends SIGTERM, and allows time to finish before any hard kill.